If a service's cloud spend shifted on a particular date, the changes merged into that service around then are worth examining. Claude Cowork can look at those merges while it traces an anomaly to its cause. To allow this, add the GitHub connector. The cloud cost anomaly workflow treats that connector as optional, so you can leave it out.